**Claude Opus 5.6 and Claude Sonnet 5.6: two wording pitfalls**

Claude Opus 5.6 and Claude Sonnet 5.6 each have a case where the arrangement of an instruction affects the result. Claude Opus 5.6 might ignore a decision or handoff note that follows tool results, so the note should open with a line that introduces it. Claude Sonnet 5.6 might miscalculate when a question asks for only a number, so the instruction should come before the question in the user message. The model IDs are `claude-opus-5-6` and `claude-sonnet-5-6`.